**Can a batch job warm the Claude prompt cache ahead of traffic?**

Loading a system prompt into the cache early serves to lower time-to-first-token for a later request. Batch processing is a poor place for that: time-to-first-token is not relevant there, and whatever the batch writes to the cache would probably be gone by the time the follow-up request executes. For these reasons the Claude API refuses a pre-warm request, meaning one with `max_tokens: 0`, when it is submitted inside Message Batches.